**Q: Our config file refers to Claude models by alias, and I'd like my logs to show the real model ID behind each alias. Do I have to keep a lookup table by hand?**

No table is needed. The Claude Models API can resolve the alias for you. Call the beta Get a Model endpoint, `GET /v1/models/{model_id}`, with the alias in the path, and the response tells you which model ID it maps to; the example response carries the model's ID in its `id` field.

Alias resolution is one of two uses of this response. The other is looking up information about a specific model, so the same request that translates your alias also returns that model's details.